Tightening both a Bundle's block entries and the environment's network access setting still leaves one Claude Tag activity unaffected in an environment that Anthropic hosts. That activity takes place on Anthropic's servers, out of reach of domain entries (the allow and block rules managed with the beta Claude Tag API, available only to Claude Enterprise organizations) and of any network setting. It is web search.